**Q: I upgraded the Anthropic Python SDK from 0.x to v1 and my import of `BetaBase64PDFBlockParam` broke. What happened to it?**

That name was a deprecated type alias, and version 1 of the Anthropic Python SDK removed it. The replacement lives in the same module, `anthropic.types.beta`, and is called `BetaRequestDocumentBlockParam`. Change the import and any annotations that used the old name:

```python
# 0.x
from anthropic.types.beta import BetaBase64PDFBlockParam

# v1
from anthropic.types.beta import BetaRequestDocumentBlockParam
```

A type checker such as `pyright` or `mypy` is a good way to find the remaining references, because it flags almost all of the v1 breaking changes as errors after you upgrade.